**Single-resource `404`: meaning and retry rule**

Status `404` on a request that targets one project or one tag key tells you that the Claude Admin API couldn't find that resource, so the ID is the thing to verify. This applies to the project tags endpoints, which are in beta. One exception allows a second attempt: a project created moments ago can return `404` for a short time. Resend that request yourself, since the SDK won't retry it. Any other `404` error for a project should not be retried.